Claude Pro sign-up on the Claude app for iOS takes five steps:

1. Launch the app and open the side menu.
2. At the bottom left, tap the gear, which may instead show your initials or photo.
3. In Settings, find the "Get more Claude" card and tap "Upgrade."
4. Tap "Get Pro plan."
5. Complete the in-app purchase by following the payment instructions.